**Drafting a reply from a Cowork briefing**

Cowork, the workspace in Claude that connects to tools such as Slack and Notion, can draft a reply to a thread after delivering a daily briefing. The draft draws on the thread history, related tasks and your current priorities. For example:

```
Draft a response to Lisa's vendor contract thread. I want to confirm we're moving forward but need to flag the budget dependency.
```